Content Credentials on code execution output are C2PA signed manifests that the Claude API adds to supported image, video, and audio files that Claude produces in the sandbox. They are present when you download such a file through the Files API. Signing needs no change to your requests and no change to how you handle responses. What a person sees in the file is unchanged, because the credential is embedded in the metadata.